A prompt cache entry written at startup by a `max_tokens: 0` warm-up on the Claude API can expire before real traffic reaches it. Two remedies exist for idle gaps: repeat the warm-up at least every 5 minutes under the default cache, or choose the 1-hour lifetime with `ttl: "1h"`. Real requests that arrive more often than every 5 minutes keep the entry alive unaided. The limit at work is the cache TTL, and pre-warmed entries are subject to it.